Marcus runs a status board for a group of cooperating agents, and he wants a tile to turn grey when one of them goes idle. His first draft keys each tile on the group's name plus the member's name.

In the TypeScript Claude Agent SDK, the hook callback for the `TeammateIdle` event receives a `TeammateIdleHookInput`. It carries two strings, `teammate_name` and `team_name`, and only one is safe to build on. `team_name` has been deprecated since v2.1.178. It holds the session-derived team name and will be removed, even though the type still declares it as a required string.

Marcus keys his tiles on `teammate_name` alone:

```typescript
function idleLabel(input: TeammateIdleHookInput) {
  return `${input.teammate_name} is idle`;
}
```

The object's `hook_event_name` is `"TeammateIdle"`, which lets a shared handler recognize this event.